# Troubleshooting: HTTP 403 from Claude Tag's Get Bundle Plugins endpoint

**Symptom.** A call to `GET /v1/organizations/claude_tag/bundles/{bundle_id}/plugins`, the Claude API's beta organization endpoint for listing the Plugins in a Claude Tag Bundle, comes back with status 403.

**Why the status alone is not enough.** This endpoint has four specific errors, and every one of them uses HTTP 403:

- `api_key_scope_missing`
- `claude_tag_writes_not_enabled`
- `compliance_configuration_restricted`
- `organization_level_scoped_api_key_required`

**Find the specific code.** Open the response body and read `error.details.error_code`. That field carries the code, for example `api_key_scope_missing`, and it is what tells the four errors apart. If your logs record only the status line, rerun the request and capture the body.

**If none of the four codes is present.** Like any method of the Claude API, Get Bundle Plugins can also return the general HTTP errors, so a failure is not always one of the four.

**Compare your headers with the reference request.** The endpoint accepts two optional headers: `anthropic-version`, which is a string, and `anthropic-beta`, which is an array of AnthropicBeta values. Anthropic's example request for this endpoint sends both, together with the API key as a bearer token:

```
anthropic-version: 2026-10-21
anthropic-beta: experimental-claude-tag-2026-10-21
Authorization: Bearer $ANTHROPIC_API_KEY
```

Checking your request against these three lines shows quickly whether it differs in the version, the beta value or the way the key is passed.